The Adaptyv EGFR competition, in its second round, supplied what the binder-gauntlet thresholds reference (anthropics/life-sciences) calls the one large public test of expression for modern de novo minibinders. Expression was high: 378 of 400 designs expressed after designers added an expression proxy. Adaptyv's blog posts on the competition recommended SolubleMPNN as a final check.